**Q: To save tokens, my chat app strips old images out of the history before calling Claude again. What does that do to prompt caching?**

A: It costs you the cached conversation. Adding or removing an image anywhere in the prompt invalidates the messages cache in Claude prompt caching. The two earlier levels of the cache, tool definitions (`tools`) and the system prompt (`system`), remain valid.

Changing the `tool_choice` parameter has the same footprint: message blocks are invalidated, and the tools and system caches are untouched. With a long cached history, weigh the tokens that you save by dropping an image against losing the cache reads on those messages.